**Q: What is a "discriminatory" patent license in GPL v3.0, and why 28 March 2007?**

Section 11 of the GNU General Public License v3.0 (reproduced for FFmpeg 7.0.2 in THIRD_PARTY_NOTICES.md of anthropics/skills) applies the label to a patent license that excludes from its coverage, prohibits exercising, or is conditioned on not exercising rights the License specifically grants. You may not convey a covered work while party to an arrangement in which you pay a third-party software distributor based on the extent of your conveying, and that distributor grants your recipients a discriminatory patent license tied to the copies you convey, or primarily to specific products or compilations containing the work. The bar is lifted if you entered the arrangement, or the patent license was granted, prior to 28 March 2007.